# Troubleshooting Claude Code: edits, hooks and settings that misbehave

Each entry below matches a symptom to a change that shipped in April 2026. Check the installed version with `claude --version` first.

### Claude overwrote a read-only file in a Perforce workspace

Set the `CLAUDE_CODE_PERFORCE_MODE` environment variable, which Claude Code 2.1.98 (April 9, 2026) added. With the variable set, the Edit, Write and NotebookEdit tools fail on a read-only file and give a `p4 edit` hint. The mode replaced a silent overwrite with a visible error, so a failed edit carrying that hint is the intended result.

### A hook failed and the reason is unclear

Read the error in the transcript. Version 2.1.98 added the first line of the hook's stderr to it, so that the failure could be diagnosed without `--debug`.

### A skill from a plugin does not show up

Run `/reload-plugins`. The 2.1.98 release improved the command to pick up skills provided by plugins without requiring a restart.

### Permission rules seem to be ignored in VS Code

Look for a warning banner. Version 2.1.94 (April 7, 2026) added one in VS Code for `settings.json` files that fail to parse, to tell users that their permission rules are not being applied. Correct the file so that it parses.

### `sandbox.network.allowMachLookup` does nothing on a Mac

Update to 2.1.97 (April 8, 2026) or later. That release made this sandbox setting take effect on macOS.

### Sandbox network access prompts stopped appearing

Check the permission mode. Version 2.1.97 made auto mode and bypass-permissions mode approve those prompts automatically.